# Worked example: session history in a desktop app (TypeScript Agent SDK)

A desktop app built on the TypeScript Agent SDK offers several session actions. Each maps to an option of `query()` or to a helper function.

**"Pick up where I left off."** Setting `continue: true` continues the most recent conversation.

**"Try another direction."** Combining `resume` with `forkSession: true` forks to a new session ID instead of continuing the original session.

```typescript
import { query } from "@anthropic-ai/claude-agent-sdk";

async function branch(sessionId: string) {
  for await (const message of query({
    prompt: "Try a different approach",
    options: { resume: sessionId, forkSession: true },
  })) {
    console.log(message);
  }
}
```

**"Undo those edits."** `enableFileCheckpointing: true` tracks file changes for rewinding. Like `continue` and `forkSession`, it defaults to `false`.

**"Fork and keep message IDs."** The standalone `forkSession()` function copies a transcript into a new session. When every message must keep its UUID, the app uses `copyTranscriptForFork()` in its place, passing in a writable stream that receives the transcript. `copySubagentsForFork()` then carries the subagent transcripts from the session over to its fork.

**"Show my usage."** `readUsageStats()` reads local transcripts and counts sessions, messages and tokens the way the `/stats` command does.

**"Serve this folder remotely."** `loadRemoteControlHost()` gives the app functions for serving local folders over Remote Control.

The four functions `copyTranscriptForFork()`, `copySubagentsForFork()`, `readUsageStats()` and `loadRemoteControlHost()` are alpha, and the app needs Agent SDK v0.3.354 or later to use any of them.